**Q: I run a newsletter on beehiiv and keep hearing that Claude can help with it. Is there a plugin, and what does it cover?**

A: Yes. The Claude plugin marketplace lists a plugin named Beehiiv, built around beehiiv, the newsletter, podcast and community platform. Its listing names six kinds of work. On the writing side, it is for drafting and editing posts. For your audience, it handles managing subscribers and segments, which are groups of subscribers. It is also for setting up automations, such as a welcome series. The remaining three areas are scheduling podcast episodes, moderating communities and reading analytics. The marketplace page has an "Add to Claude" link for the plugin.